Finding out how embedding-based tool search for Claude behaves at production scale calls for a test with hundreds or thousands of tools. A developer has to run that experiment on a bigger library, because the demonstration in the Claude Cookbook uses only a small tool set. The recipe "Tool search with embeddings" (November 24, 2025) lists such testing as a next step called "Scale to larger libraries".